Screen Browser, a plugin in the Claude marketplace for recording videos of web apps, splits the work between the user, the user's AI and itself. According to its listing, the user either gives their AI the app's address or lets the AI read their code. The AI then writes the script. Screen Browser records the video and hands it back.